An IT administrator supporting a law firm has been asked to review the file that controls which community skills can be installed, and he wants to know what each part means. In the `legal-builder-hub` plugin (anthropics/claude-for-legal), that file is `allowlist.yaml`, written by the `cold-start-interview` skill following the schema in `skill-installer/references/allowlist.md`. It has five fields:

- `mode:` is `restrictive` or `permissive`.
- `registries:` holds what the user provided plus the default.
- `publishers:` lists GitHub owners or orgs that the user named or that own the trusted registries.
- `connectors:` stays empty unless the user provided a list.
- `licenses:` is seeded from the deployment context: Personal, Firm-internal or Product-embedding.

The installer reads this file before fetching anything. So that a human can see the policy too, the interview summarizes it in the profile under `## Sources I trust`.